# Questions and answers: sorting Claude API tools

**How are the tools organized?**
There are three groups, separated by who writes the schema and who executes the call.

| Group | Schema | Execution |
| :--- | :--- | :--- |
| Your own tools | Written by you | Your application |
| Anthropic-schema client tools | Published by Anthropic | Your application |
| Server tools | Provided by Anthropic as part of the tool | Anthropic's infrastructure, with no handler code from you |

**I have a remote MCP server. Must I build a client for it?**
No. The MCP connector, listed among the server tools, connects to remote Model Context Protocol (MCP) servers from the Messages API without a separate MCP client. Developers who do want their own client can follow the Model Context Protocol guide to building one.

**My application has thousands of tools. Which feature addresses that?**
The tool search tool does. It is a server tool through which Claude finds tools and loads them on demand.

**Can a faster model get input from a more intelligent one while it is generating?**
Yes, through the advisor tool, which is also a server tool. The faster model is called the executor and the higher-intelligence model is called the advisor, and the consultation takes place mid-generation.

**Where does Claude Managed Agents fit?**
It comes with a built-in toolset, which Claude uses autonomously inside a session. Custom tools are possible there too, added in a way that is particular to Managed Agents and explained on its Tools page.

**Where are the `type` strings, versions and beta headers for each tool?**
The Tool reference in the Claude Platform documentation lists them.